TravExp, the Claude marketplace plugin for creating interactive travel itineraries, provides two tools. Its listing names them `generate_itinerary` and `text_to_itinerary`. The same listing describes what a user can do with the plugin in Claude: start a new trip plan, or turn any Claude-generated itinerary into a TravExp experience.